Lucas writes a scaffolding CLI in Node.js and wants it to point Claude Code users to the companion plugin he has listed in `claude-plugins-official`. His first idea was a `console.log` banner, but that would show up for everyone.

Claude Code reads a one-line `<claude-code-hint />` tag from a tool's stderr and turns it into a one-time install prompt. In Node.js, Lucas writes the tag only when the `CLAUDECODE` environment variable is present:

```javascript
if (process.env.CLAUDECODE) {
  process.stderr.write(
    '<claude-code-hint v="1" type="plugin" value="example-cli@claude-plugins-official" />\n',
  )
}
```

He swaps `example-cli` for his plugin's name in the official marketplace. Gating on `CLAUDECODE` reaches every Claude Code version, though IDE extensions also set it in their integrated terminals, so the tag prints there when someone runs the CLI by hand.